An infrastructure engineer is about to put a streaming research chat behind her company's proxy and wants a list of known traps before she changes anything.

The Chat SDK × Claude Managed Agents quickstart (anthropics/claude-quickstarts) keeps them in `skill.md`, alongside an ordered checklist and a debugging table. The gotchas it covers include the awaited handler and why fire-and-forget dispatch breaks on the web adapter, and reconciling token previews. It covers sessions as state, with the `ownedSession` check on conversation IDs supplied by the browser, and `getUser` as the single auth boundary for all four API routes. It also explains the "Brief ready" card, which is never stored and is strictly validated on the client, and the per-organization gate on streaming. Most relevant to her deployment, it covers proxies reaping the held HTTP response that carries the reply.